**Reconciling archived Enterprise figures with new ones**

An analyst at a Claude Enterprise organization may re-query a week already saved in a spreadsheet and get a bigger token total. One explanation is wider coverage. The Usage and Cost Analytics API (beta) includes activity from products such as Claude Code in the terminal, Cowork, and text chats in Claude. Archived numbers lack that activity if they came from the legacy report that leaves it out, `/v1/organizations/usage_report/messages`.